**Removing a tool versus blocking some of its calls in Claude Code**

Deny rules in Claude Code come in two shapes. A scoped one like `Bash(rm *)` keeps Bash usable and refuses just the calls matching the pattern as written. A bare name takes tools out of Claude's context: Edit with `"Edit"`, all MCP tools with `"mcp__*"`, all tools with `"*"`. `EndConversation` isn't removed as long as some other tool is left. For a session running on the machine where it was started, both shapes are passed through the CLI flag `--disallowedTools`, also spelled `--disallowed-tools`.